The `agent` body parameter of Update Session (`POST /v1/sessions/{session_id}`, a beta Managed Agents endpoint in the Claude API) updates a session's agent configuration mid-session. Its type is `BetaManagedAgentsSessionAgentUpdate`, and just two fields can be changed through it: `tools` and `mcp_servers`. Two conditions apply. The session has to have been created from an agent or deployment reference, and it cannot be running when the update is sent.